# The four phases of a Claude for nonprofits rollout

Administrators who bring Claude into a nonprofit can follow a four-phase framework for launching it and then scaling it. The framework is flexible and self-paced, so each team moves through the phases at the speed that suits it.

1. **Foundation** covers technical setup and access. Admins complete user management and technical configuration, meaning single sign-on (SSO) and, on Enterprise plans, SCIM as well. They also set policies for data retention and sharing.
2. **Activation** is about first users and early wins.
3. **Acceleration** deals with scaling and integration.
4. **Expansion** turns to advanced use cases and impact.

No timeline counts as the "right" one. A nonprofit may move quickly toward adoption across the whole organization, or it may take a measured approach that concentrates on particular departments. A food bank that introduces Claude to all of its staff in short order and a museum that begins with its development office alone are both using the framework as intended.

The last phase explains what makes a rollout hold up over time. Sustainable adoption depends on building expertise inside the organization. AI use is shifting from something optional to something embedded in what a role is expected to include. As that happens, the organization's trained champions, the staff members who have learned Claude well enough to help colleagues, become a peer support network, and that network is what scales the impact across the organization.